A property manager's assistant app, built by Leila, keeps long tenant conversations going. She reorganized how requests are assembled and tucked the condensed history in after a greeting, and in one code path inside a system message. Both versions now get rejected.

The condensed history is a `compaction` block, and the Claude Messages API is strict about where it goes. It returns HTTP 400 with `error_code: "compaction_block_misplaced"` in two cases: when the `compaction` block is not the first block of the conversation, or when it sits in a `system` message. Leila hit both.

To resolve it, she moves the `compaction` block so that nothing comes before it in the conversation, and she keeps it out of any `system` message. The error's `details`, `CompactionBlockMisplacedErrorDetails`, carries the same `error_code`.